In a brewery's production planner, one model does the work and consults a second for guidance on hard batches. The developer upgraded the working model to Claude Fable 5.2, left the consultant on Claude Fable 5.1, and now gets errors.

This setup uses the advisor tool (beta), where the working model is the executor and the consultant is the advisor. The advisor must be at least as capable as the executor. A Claude Fable 5.2 executor accepts only Claude Fable 5.2 or Claude Mythos 5.2, a breaking change from Claude Fable 5.1. Any other advisor returns a 400 `invalid_request_error`.

Set `model` in the advisor tool definition to `claude-fable-5-2` or `claude-mythos-5-2` together with the executor change. Do it in new conversations: it edits `tools`, so resending earlier thinking blocks fails the prefix check. A Claude Fable 5.2 advisor also returns its advice encrypted, which matters if code reads that text.